**Q: Which metrics does "Cyber at the Frontier, Level 1" tell you to track?**

Anthropic's "Cyber at the Frontier, Level 1" workshop gives attendees three numbers to track:

- Time from finding to a fix running in production
- People-minutes per fix
- Findings closed with proof

The first number ends when the fix is running in production, and the third counts findings whose closure comes with proof. The second measures human time, in minutes, for each fix. Attendees also leave the workshop with their 30-day next steps, which Anthropic lists together with these three numbers.